Gluing text fragments together by hand is how one greenhouse-monitoring script rebuilds each of Claude's replies for its history panel. Its Python author wants growers to see live output but also needs the finished message, without maintaining a buffer.

The Python SDK's tool runner, a beta feature that executes Claude's tool calls and keeps the conversation state, covers both needs. Passing `stream=True` to `client.beta.messages.tool_runner(...)` makes the runner yield `BetaMessageStream` objects, one per turn. Each can be iterated for events, and its `get_final_message()` method returns the accumulated message for that turn, which replaces the hand-built buffer.

```python
client = anthropic.Anthropic()
# read_humidity is a tool defined with @beta_tool
runner = client.beta.messages.tool_runner(
    model="claude-opus-5-6",
    max_tokens=1024,
    tools=[read_humidity],
    messages=[{"role": "user", "content": "How humid is bay 3?"}],
    stream=True,
)

history = []
for message_stream in runner:
    for event in message_stream:
        print("event:", event)
    history.append(message_stream.get_final_message())
```